**We have Markdown files in `.claude/commands/` from a while back. Is that still the way to add custom slash commands for Claude Code and the Agent SDK?**

Those files still work, but skills are now the recommended successor. Custom command files are flat Markdown files placed in `.claude/commands/`, and each filename becomes a command name. They're an older artifact form that behaves the same as a skill, and the Claude Agent SDK lists them in the `slash_commands` field of its `system/init` message alongside built-in commands and skills. For new work, write a skill instead: a directory holding a `SKILL.md` file, such as `.claude/skills/<name>/SKILL.md`. A user-invocable skill's name becomes a command automatically.